# Code review: adding sound to a Claude Code mod's theme

This JavaScript mod is meant to set dark mode and ring three bell notes when Claude finishes a turn. Theme sound needs Claude Code v2.1.329 or later in the Claude Desktop app's Code tab.

```javascript
const look = { overrideColorScheme: 'dark' }
const sound = {
  cues: {
    done: { layers: [{ wave: 'bell', notes: ['C5', 'E5', 'G5'], step: 0.15, gain: 1.5 }] },
  },
}

export function register(on) {
  on('session.start', async ($, e, next) => {
    await $.theme.set({ sound })
    await $.theme.set(look)
    return next(e)
  })
}
```

**Blocking: `gain` is out of range.** `$.theme.set` refuses the call with `sound.cues.done.layers[0].gain is a number, 0 to 1`.

**Blocking: the second call drops the sound.** Even with a valid `gain`, any later `$.theme.set` that lacks `sound` removes it, and so does `$.theme.clear()`. The speaker button in the title bar vanishes with it, except when the app shows that button for a `$.audio.play` clip. Calls from other mods have the same effect, so test with other theme mods turned off.

**Loudness.** Sound is off until the user selects the speaker button, but it then stays on across sessions and themes on that device until they turn it off, sign out, or switch accounts. Someone who enabled it earlier hears this theme from load, so choose a `gain` for them.

With `gain: 0.3`, the hook body becomes:

```javascript
try {
  await $.theme.set({ ...look, sound })
} catch (error) {
  $.ui.log(error.message)
  await $.theme.set(look)
}
return next(e)
```

If a bad value returns, this fallback loads the theme silently with no speaker button, and the transcript holds the error naming the field to fix.